A technology reporter is writing about a product that two companies deliver together, and her editor asks whether there is a financial tie between them that readers should know about.

The product is Claude via AWS AI Factories, which lets enterprises run Claude in their own data center on a dedicated deployment that AWS builds and operates, with Claude served through Amazon Bedrock. Anthropic's announcement, titled "Run Claude on premises via AWS AI Factories," disclosed such a tie. An asterisk on the sentence introducing the offering leads to a footnote that reads: "Amazon is an investor in Anthropic." The reporter can state that Amazon is an Anthropic investor and attribute the disclosure to Anthropic's own announcement.